`MockTelecomMerchant` is the `MerchantBackend` of the telecom example in Anthropic's anthropics/commerce-agents repository. It is defined in `api/mock_merchant.py` and sits over the same `MockTelecom` that backs the storefront. For a plan, the `stock` value is its active lines, and `stage_price_update` and `stage_promotion` put that number in `guardrail_notes`. A plan restock raises `ChangeNotApplicable`. Applied changes write back to the storefront.